# Code review: systemd additions for the self-hosted Agent Proxy

A colleague wants the Claude Code self-hosted Agent Proxy on a VM to listen on port 443 and to run a request hook with the default timeout of 30 seconds. The proposed lines for `sudo systemctl edit agent-proxy` are:

```ini
[Service]
User=root
Environment=SELF_HOSTED_AGENT_PROXY_LISTEN_ADDR=:443
Environment=SELF_HOSTED_AGENT_PROXY_HOOKS_DIR=/etc/agent-proxy/hooks
```

**Root is unnecessary.** The proxy doesn't need it. A port below 1024 takes `AmbientCapabilities=CAP_NET_BIND_SERVICE`.

**The stop timeout is missing.** With a request hook, `TimeoutStopSec` rises to the hook's timeout plus 15 seconds whenever that sum exceeds 30 seconds. Here 30 plus 15 gives 45. The restart, stop, and out-of-memory lines of the example unit stay in place.

```ini
[Service]
AmbientCapabilities=CAP_NET_BIND_SERVICE
TimeoutStopSec=45
Environment=SELF_HOSTED_AGENT_PROXY_LISTEN_ADDR=:443
Environment=SELF_HOSTED_AGENT_PROXY_HOOKS_DIR=/etc/agent-proxy/hooks
```

**Check file access for the proxy's account.** It must be able to read each file that the settings name, plus every `file:` path in the secrets file if one is used. The Agent Proxy key goes in a file that no other account can read.

**About the planned follow-up.** The change description mentions adding a corporate egress proxy URL with a password in it as another `Environment=` line. On a VM, that URL belongs in an `EnvironmentFile=` that only root can read. A Kubernetes deployment reads it from a Secret with `secretKeyRef`.